# Architecture memo: retiring the `ToolChoice` toggle in a C# invoicing service

**To:** invoicing team
**Scope:** Messages API calls to Claude Opus 5, with prompt caching enabled

Our C# service changes `ToolChoice` twice per conversation. This is the parameter that Go also spells `ToolChoice`, that Java and PHP call `toolChoice`, and that appears as `tool_choice` in Python. Its value is an object whose `type` is `auto`, `any`, `tool` or `none`, and the `tool` type takes a `name` as well. The current sequence is:

```text
chat turns:     {"type": "auto"}
invoice step:   {"type": "tool", "name": "create_invoice"}
final summary:  {"type": "any"}
```

**The cost.** Whenever the value differs from the previous request, the cached messages are invalidated. Tool definitions and the system prompt remain in the cache, so the loss falls on the conversation history.

**Why the toggle exists.** The invoice step was forced because we wanted arguments that match the tool's `input_schema`. The summary step was forced because we wanted JSON of a fixed shape.

**Proposal.** Keep `auto` on every request and meet each goal directly.

* For schema-matching tool inputs, enable strict tool use by setting `strict: true` on the `create_invoice` definition.
* For the fixed-shape JSON summary, use structured outputs.

**What we give up.** Under `auto`, Claude Opus 5 may respond without calling `create_invoice`, so the service must check for a `tool_use` block. A guarantee of both a call and matching inputs would need `any` combined with strict tool use. Claude Opus 5 accepts `any` unless manual extended thinking is on, but Claude Opus 5.5 and 5.6, among other models, return a 400 error for it.